An organization that signs up for Claude on a Team or Enterprise plan does so as a commercial customer under Anthropic's Commercial Terms of Service. Under that agreement, the organization decides who can join its team and keeps control over what its Users submit. An account on either of these two plans is called a Claude for Work account. Accounts on the Free, Pro and Max plans are consumer accounts and do not carry that name.